**My retry logic might send the same dream cancellation twice. Will the Claude API throw an error?**

A repeat cancel on a dream that is already `canceled` is harmless: the Dreams API returns the dream unchanged. The 400 error is for a different case, namely canceling a dream that is `completed` or `failed`. A dream here means the asynchronous job that reorganizes a memory store, and the endpoint is `POST /v1/dreams/{dream_id}/cancel` (research preview). Behavior depends on the dream's status:

- `pending` or `running`: the dream is stopped, unless it reaches `completed` or `failed` first.
- `canceled`: the dream comes back unchanged.
- `completed` or `failed`: the request returns a 400 error.

Your retry code therefore needs to handle the 400 for dreams that have finished or failed.